**What happens to a metadata field the PDF doesn't show?**

Curious about this, since I extract document metadata a lot. When Haiku is asked for a filing date that isn't on the page, what comes back?

**Answer:** The Claude Cookbook's Python recipe "Using Haiku as a sub-agent" includes such a case. In its sample output, the Claude Haiku 5.5 call that read Apple's Q3 FY2023 PDF filled in what it could identify:

- Document type: Condensed Consolidated Statements (10-Q excerpt)
- Fiscal quarter: Q3 FY2023
- Period-end date: July 1, 2023
- Scope: unaudited quarterly statements, plus nine-month year-to-date comparisons

For the filing or release date it offered no date and wrote "Not explicitly stated in the provided document excerpt."